A podcast producer records remote panels through a meeting embedded in her studio's site. She asks her developer, Lars, to flag guests whose connection is weak and to track who is talking.

The Zoom plugin's skill for the Zoom Meeting SDK Web Client View lists four audio/video events. `onActiveSpeaker` delivers an array of `{userId, userName}`. `onNetworkQualityChange` delivers `{level, userId, type: 'uplink'}`, where `level` runs from 0 to 5: 0–1 is bad, 2 is normal and 3–5 is good. `onAudioQos` and `onVideoQos` carry QoS data for audio and for video.

Since only 0 and 1 count as bad, Lars flags levels at or below 1:

```javascript
ZoomMtg.inMeetingServiceListener('onNetworkQualityChange', (data) => {
  if (data.level <= 1) console.log('Bad network:', data.userId);
});

ZoomMtg.inMeetingServiceListener('onActiveSpeaker', (data) => {
  console.log('Active speaker:', data);
});
```